# Worked example: an interrupted privacy-legal interview

This walkthrough applies the instructions that the cold-start-interview skill gives Claude in the privacy-legal plugin (GitHub repository anthropics/claude-for-legal). Suppose a user runs `/privacy-legal:cold-start-interview` for the first time.

The skill calls first for a "fork-first" preamble of 3-4 short lines. It describes the plugin as meant for people who run the privacy program, covering privacy impact assessments (PIAs), data processing agreement (DPA) reviews, data subject access request (DSAR) responses and regulatory gap analysis, and it sends others to `/legal-builder-hub:related-skills-surfacer`. Nothing more is to appear until the user picks quick or full. This user picks full.

Suppose an upcoming question has 5 subparts. The skill counts that as 5 questions, which exceeds its limit of 2-3 answerable prompts per turn. Its test is whether the user can answer without scrolling, and it favors tap-through formats, which suit a question such as controller vs. processor.

When the interview needs something probably on file already, such as an escalation matrix, the prescribed request is "Paste a link or a doc, or give me the short version." For a typed answer, such as DPA negotiating positions, Claude is to say "This one needs a typed answer — I'll wait" and stay on that question until a reply arrives. For a seed document such as the DPA template, the user may paste it, share a file path or URL, or say "skip for now," which gets the gap flagged.

Midway through, the user says "let me come back to this." Claude is then to save a partial configuration to `~/.claude/plugins/config/claude-for-legal/privacy-legal/CLAUDE.md`, with `[PENDING]` on unanswered fields and this line at the top:

```
<!-- SETUP PAUSED AT: [section name] — run /privacy-legal:cold-start-interview to resume -->
```

At the next run, Claude is to offer resuming or starting over, without repeating answered questions.